Cloning repositories and pushing branches on GitHub Enterprise Server relies on the Contents permission of Claude Code's GitHub App. Opening PRs and leaving review comments uses Pull requests, answering issue mentions uses Issues, and publishing Code Review check runs uses Checks. Adding a webhook to a plugin marketplace repository, which happens when **Sync automatically** is on for it in the **Marketplaces** tab or page of claude.ai's **Organization settings**, uses Repository hooks. The app manifest, offered on Team and Enterprise plans, grants all five read and write access.